**Review checklist: four mistakes in a Claude for Office bootstrap handler**

A bootstrap handler returns per-user JSON to the Claude for Office add-in at startup. The `/claude-for-msft-365-install:bootstrap` command in anthropics/financial-services warns about several ways such a handler can go wrong.

**Does it trust an unverified token?** A handler that skips JWT validation and reads `preferred_username` from an unchecked token is, in the command's words, "an open endpoint with extra steps." A correct one verifies the signature against Microsoft's JWKS key set, matches the `aud` (audience) and `iss` (issuer) claims exactly, and looks the user up by `oid`.

**Does CORS stop at the handler?** CORS is the set of response headers by which a server lets a browser page read it from another origin. The handler can work while skills never load, because the presigned skill URLs it hands out point at a bucket with no CORS config. Every returned URL needs it.

**Is `access_policies` complete and correctly typed?** This key is the per-user layer of the manifest key with the same name, and it holds allow/deny statements. It must be a native JSON array, never a string. Since it replaces the manifest's array for that user, the reviewer should confirm that org-wide statements are repeated in it.

**Is `bootstrap_expires_at` being used as a keepalive?** That timestamp tells the add-in when the config goes stale, and it is meant for handlers that vend short-lived tokens. When nothing in the response expires, the refetch it triggers is wasted.